**Ready-made tools for automating a Mac desktop**

Controlling applications, sending mouse and keyboard input, scrolling, running shell commands and capturing the current state of the desktop are the areas an agent needs covered when it automates a Mac. Pre-built tools for each of these areas ship with MacOS-MCP, the open-source MCP server for macOS desktop interaction found in the Claude marketplace.